Forty small services make up a food-delivery marketplace's Google Kubernetes Engine (GKE) cluster, and one of them, a menu tagger, needs the Claude API. The cluster admin manages identity purely in Kubernetes and would rather not pair the pod's service account with a Google one.

Pairing is optional. Workload Identity Federation (WIF) exchanges a workload's token for Claude API access, and GKE pods have a second path: the cluster's own OpenID Connect (OIDC) issuer together with a projected `serviceAccountToken` volume. The issuer URL has this form:

```text
https://container.googleapis.com/v1/projects/PROJECT/locations/REGION/clusters/CLUSTER
```

Because the URL names the project, region, and cluster, this issuer is cluster-specific. It takes the place of `accounts.google.com`, the issuer seen when GKE Workload Identity binds a Kubernetes service account to a Google service account. The admin's setup follows the Kubernetes WIF pattern rather than the Google Cloud one.